Luca, a finance analyst, tells his administrator that the passkey he used to confirm sensitive actions in Claude is no longer on his account. The administrator, Noor, wants to check whether it was removed and which passkey it was.

Removals are visible in the Claude Compliance API activity feed. The `step_up_credential_revoked` activity is recorded when a passkey for confirming sensitive actions is removed from a user's account. Its `credential_id` string identifies the removed credential and looks like `"sucr_..."`. Noor can fetch removals together with enrollments, because `step_up_credential_enrolled` activities also carry a `credential_id`:

```
GET /v1/compliance/activities?activity_types[]=step_up_credential_revoked&activity_types[]=step_up_credential_enrolled
```

From the revocation she reads the `credential_id`, the `actor` and the optional `created_at`. The `activity_types[]` filter cannot be combined with `exclude_activity_types[]` in the same request.